Before Omar's robotics startup adopted infrastructure as code, a federation rule was already enabled for one of its workspaces. Omar now wants Terraform to manage that existing link.

The Anthropic Terraform provider (`anthropics/anthropic`, in public beta) supports importing an existing `anthropic_federation_rule_workspace`, the resource that enables a federation rule for a workspace. The `terraform import` command can be used for this. It takes the resource address followed by a composite ID made of two parts separated by a slash, with the federation rule ID first and the workspace ID second:

```shell
terraform import anthropic_federation_rule_workspace.example_federation_rule_workspace '<federation_rule_id>/<workspace_id>'
```

Omar replaces `<federation_rule_id>` with his rule's ID and `<workspace_id>` with his workspace's tagged ID, keeping the slash between them. These two values correspond to the resource's required arguments, `federation_rule_id` and `workspace_id`.